Fixing a bug in one place is usually not enough in the hand-written code of anthropics/anthropic-sdk-csharp, the Anthropic C# SDK, because much of that logic has more than one copy. Among the platform packages, SigV4 signing lives in `Anthropic.Aws` and again in `Anthropic.Bedrock`, while request validation and URL rewriting are repeated for Bedrock and Vertex. The stable and beta surfaces produce paired classes as well, such as `MessageContentAggregator`/`BetaMessageContentAggregator` and `AnthropicClientExtensions`/`AnthropicBetaClientExtensions`.